# Design Note: A Skill Adoption Dashboard

**Data feed.** The dashboard reads the Claude API's Get Skill Usage endpoint, `GET /v1/organizations/analytics/skills`, which is open to Claude Enterprise organizations through a key with the `read:analytics` scope. Each `AnalyticsSkillActivity` object in the `data` array becomes one table row.

**Columns.** An adoption group shows `distinct_user_count`, `invocation_count` and `enable_count`. A product group expands `chat_metrics`, `claude_code_metrics`, `cowork_metrics` and `office_metrics`. A value group shows `estimated_overage_spend` and `attributed_list_price`, formatted with `currency`.

**Decision 1: label usage columns "activations".** The endpoint counts a skill as used only on explicit activation, meaning the model invokes it, or a user runs its slash command, and the instructions are read into context as part of that step. A skill that is only installed or listed as available is not counted. Neither is one whose content is preloaded, injected by a hook, or read as a plain file. A tooltip states this, so that a team delivering skill content through hooks does not read low numbers as proof that nobody sees it.

**Decision 2: render null and "0" differently.** Both money fields are null when the organization does not have spend reporting enabled, and on `office_agent` product cuts dated before 2026-06-18, when Office Agent attribution data begins. Those cells show a dash. A "0" shows as $0.00 with a field-specific caption: "no overage spend attributed" for `estimated_overage_spend`, and "attributable usage existed, none attributed to this skill" for `attributed_list_price`. Office Agent money charts start on 2026-06-18.

**Decision 3: avoid the heading "skill cost".** The two amounts describe requests or messages that involved the skill, and those would have cost something anyway. The value group is titled "Requests involving this skill".